While drawing an architecture diagram for a screenwriting assistant, a developer reaches the box where Claude reuses a long script between requests. She wants to label accurately what is kept on the server side and for how long, and she has guessed that a full copy of the script is saved.

For prompt caching on Claude Platform, the guess is wrong. The feature is eligible for zero data retention (ZDR), with restrictions that apply to Covered Models. Prompts and Claude's outputs are not stored. What is held is KV cache representations and cryptographic hashes, kept in memory for the cache TTL, the entry's lifetime, and promptly deleted after it expires. That lifetime is 5 minutes by default, refreshed whenever the cached content is used, with a 1-hour duration available at additional cost.